# Choosing `view=basic` or `view=full` for Claude API memory requests

The Claude API's beta memory endpoints work with memories, which are text documents kept at paths in a memory store, and with memory versions. An optional query parameter, `view`, determines whether a `memory` or `memory_version` in the response arrives with its text. The value `"full"` populates `content`, and `"basic"` sets `content` to `null`.

## What happens when `view` is omitted

| Operation | Default |
|---|---|
| Retrieve | `full` |
| List | `basic` |
| Create | `basic` |
| Update | `basic` |

## Picking a value

**You want to read one memory.** Retrieve it and leave the parameter off, since the text is included by default.

**You just created or updated a memory and want the stored text back.** Pass `view=full`. Without it the response shows `content: null`.

**You want to know which memories changed.** Stay with `basic`. The fields `content_size_bytes` (the content's size in UTF-8 bytes) and `content_sha256` (its hash) are filled in under either view, so a client can diff without downloading any text.

**You want the text of many memories from a list.** Use `full` and plan for small pages. On list endpoints it caps `limit` at 20, so no page holds more than 20 items. Each memory's content can be as large as 100 kB (102,400 bytes), which is worth remembering when estimating how much a full page will transfer.